**One developer has Claude Code and her neighbor doesn't**

Two backend developers at an insurance firm sit side by side. Mei uses Claude Code every day, while Jonas, who joined last month, has no access to it. Their company is on a legacy seat-based Claude Enterprise plan.

Seat type is the thing to check. On legacy seat-based plans there are two:

| Seat type | Claude Code access |
|---|---|
| Standard | No |
| Premium | Yes |

If Jonas holds a Standard seat, he needs a Premium one. An administrator assigns it under Organization settings > Members in the Claude Enterprise admin console. Admins and above can change a member's seat type, while buying additional seats is limited to Owners and Primary Owners. The Standard and Premium names apply to the legacy seat-based model; usage-based plans have different seat types.